**Reading a memory version with a gcloud access token**

The output of `gcloud auth application-default print-access-token` serves as the bearer token in this request, which reads one recorded change from a memory store:

```bash
curl https://claude.googleapis.com/v1/projects/$ANTHROPIC_GOOGLE_CLOUD_PROJECT/locations/global/workspaces/$ANTHROPIC_GOOGLE_CLOUD_WORKSPACE_ID/invoke/v1/memory_stores/$MEMORY_STORE_ID/memory_versions/$MEMORY_VERSION_ID \
    -H 'anthropic-version: 2026-10-21' \
    -H 'anthropic-beta: agent-memory-2026-07-22' \
    -H "Authorization: Bearer $(gcloud auth application-default print-access-token)"
```

Both the project and the workspace ID are placed in the URL path. This is how the Claude API's beta Retrieve a Memory Version operation is called on Google Cloud (Anthropic managed).